The builder of a language-tutoring site has her homepage at `https://www.example.com` and her sign-in callback at `auth.example.com`. She is about to open the product to customers who pay for their own Claude usage, and wonders whether she must show ownership of each hostname separately.

For a Linked billing app, part of the Claude Platform OAuth beta, the Claude Console defines a domain as a hostname with any leading `www.` dropped. Her homepage therefore has the domain `example.com`, and since an app takes its domain from its homepage, that is also the app's domain.

She proves control by adding the DNS TXT record that the **Prove your domain** step supplies. A proven domain covers itself along with its subdomains, so proving `example.com` takes care of `auth.example.com` too. Once proven, a domain stays proven.